Anthropic's customer Q&A with Pendo, a product analytics company, reports that Pendo needed 3 months to build an AI-native product. According to the Q&A, the product processes billions of data points, and Pendo built it using two Anthropic products. One is Claude Code. The other is Claude Managed Agents, a suite of composable APIs for building and deploying cloud-hosted agents at scale.